The `query_source` attribute on Claude Code's OpenTelemetry cost and token metrics helps locate Claude Code's own auto mode classifier usage. Filter it for `"auxiliary"`, then group by the `model` attribute. The result also contains any other `"auxiliary"` usage of the classifier's model, Claude Sonnet 5 by default. These totals include classifier requests on v2.1.326 and later with credentials such as an API key, cloud account, or Enterprise `/login` sign-in.